An image that turns out to be twice the resolution of the screen coordinates is a problem that developers of Claude browser use integrations commonly meet on one platform. The cause, according to Anthropic's computer and browser use guidance of May 13, 2026, is that captures are often taken at a device pixel ratio of 2. The platform in question is macOS.